**How verified breaks reach the close commentary**

Verified breaks end up in month-end close commentary by way of an event passed between two agents in Anthropic's anthropics/financial-services repository. The sender is the `gl-reconciler` agent, and the event type is `handoff_request`. On the other side is the agent that handles accruals, roll-forwards and variance commentary, which takes the breaks and works them into what it writes for the close. That receiving agent is the Month-End Closer managed-agent template.